The host argument of `build-manifest.mjs`, the Claude Office add-in manifest builder in the claude-for-msft-365-install plugin, selects which Office apps a manifest covers, and one file is generated per host. The value `office` covers Excel, Word and PowerPoint and uses the template `pivot.claude.ai/manifest.xml`. The value `outlook` covers Outlook mail and calendar and uses `pivot.claude.ai/manifest-outlook-3p.xml`. Outlook has its own template because Microsoft's `MailApp` schema is distinct from the `TaskPaneApp` schema shared by the other three apps.